Earnings reviewer, a template among Anthropic's ten pre-built finance agent reference architectures for Claude, works in the research and client coverage group. It reads transcripts and filings, updates models, and flags changes that are relevant to a thesis. The template bundles the skills, tools, and data connections this workflow needs, and a firm can adapt it to its own modeling standards.